Upgrading from Claude Fable 5.1 to Claude Fable 5.2, in the pre-release form Anthropic tested, reduced both cost and score on the 44 fully graded tasks of DeepResearch Bench II, a research-agent benchmark. At `low` effort, cost per task fell 61% and the score fell 5.8 points. At `medium` the changes were 54% and 7.0 points, and at `high` they were 20% and 4.7 points. None of the three 95% intervals for the score differences included zero.